Self-hosted Claude Managed Agents is available by request, and the request goes to your Anthropic account team. Some developers already belong to a Claude Console organization that has been granted access. In that case no new request is needed to see the documentation for the feature: sign in to the Claude Console at https://platform.claude.com, switch to that organization, and reload the documentation page.